Ben keeps all of his nonprofit's server configuration in Git and refuses to commit passwords. For the server that will give developers company sign-in to Claude Code, he planned a script to strip secrets before each commit.

No script is needed. The Claude apps gateway, a self-hosted service between Claude Code and the model provider, reads secrets through `${ENV_VAR}` expansion, so `gateway.yaml` can stay in version control. A minimal file:

```yaml
listen:
  host: 0.0.0.0
  port: 8080
  public_url: https://claude-gateway.internal.example.com

oidc:
  issuer: https://login.example.com
  client_id: 0oa1example2
  client_secret: ${OIDC_CLIENT_SECRET}
  allowed_email_domains: [example.com]
  userinfo_fallback: true

session:
  jwt_secret: ${GATEWAY_JWT_SECRET}
  ttl_hours: 1

store:
  postgres_url: ${GATEWAY_POSTGRES_URL}

upstreams:
  - provider: bedrock
    region: us-east-1
    auth: {}

auto_include_builtin_models: true
```

Ben substitutes his own `public_url`, `oidc` and `upstreams` values and generates the JWT secret with `openssl rand -base64 32`. The `ttl_hours: 1` line sets the session lifetime.